Claude Opus 5.5, Claude Sonnet 5.5, and Claude Haiku 5.5 are the only models with preserved thinking on every listed platform. The feature determines which thinking blocks from earlier turns a model can use. Through the Messages API, the three models have it on the Claude API, Amazon Bedrock, Amazon Bedrock (bedrock-runtime), Claude Platform on AWS, Claude Models on Google Cloud (Anthropic managed and Google managed), and Microsoft Foundry (hosted on Anthropic and hosted on Azure).